An engineer at a tabletop-miniatures print farm sketched a custom Dockerfile to bake her routing settings into an image, all so Claude could query a job queue on a private machine. A mount does that work.

MCP tunnels on Claude Platform (research preview, access by request) connect Claude to private MCP servers through a proxy container. In the quickstart's `docker-compose.yaml`, that container uses an image pinned by sha256 digest and receives its settings from the host:

```yaml
mcp-proxy:
  image: us-docker.pkg.dev/anthropic-public-registry/images/mcp-proxy@sha256:d243d30642d39857a0579e465cb3b9bf3ae7c1141e83143bb6856777a31467a5
  volumes:
    - ./config/mcp-proxy.yaml:/etc/mcp-gateway/config.yaml:ro
    - ./data:/data:ro
  restart: unless-stopped
```

The names differ on each side of the first mount. She edits `./config/mcp-proxy.yaml` on the host, and the proxy finds it at `/etc/mcp-gateway/config.yaml` inside the container. The `:ro` suffix makes the mount read-only.